**The `VideoQuality` enum in the Zoom Video SDK**

`VideoQuality` is a Zoom Video SDK enum with five values, as given in the HD Video Resolution guide of the partner-built Zoom plugin (Anthropic's knowledge-work-plugins repository): Video_90P = 0, Video_180P = 1, Video_360P = 2, Video_720P = 3 and Video_1080P = 4. An app subscribes to a specific quality by passing one of these values to `stream.attachVideo` or to `stream.renderVideo`.

```javascript
// Attach video at specific quality
await stream.attachVideo(userId, VideoQuality.Video_720P);

// Or with renderVideo
await stream.renderVideo(canvas, userId, 1280, 720, 0, 0, VideoQuality.Video_720P);
```